**Deny: turning down a plugin publish request in Claude**

**Deny** turns down a member's request to publish a plugin to a Claude Team or Enterprise organization. The reviewer who selects it enters a reason, and the member sees that reason on their plugin's page. A denial closes that particular request. It doesn't end the matter for the plugin, since the member can revise it and submit a new request.